Execution in your own application, a schema supplied by Anthropic and no beta header: several Claude API tools share this combination. For shell commands the entry's `type` is `bash_20250124`, and for memory it is `memory_20250818`. Text editing uses `text_editor_20250728` or `text_editor_20250124`, browser use is declared as `browser_toolset_20260801`, and the async tools feature includes the wait tool, `wait_20261101`. All of them are called client tools, as opposed to server tools, which run on Anthropic's infrastructure.